Sana leaves Claude Code working on long refactors and comes back to two annoyances. Sometimes it has finished before the tests were run, and after a very long conversation she has to paste her key rule about the public interface again.

Two hooks address these cases. A hook in Claude Code is logic that runs deterministically at a set point in the agent lifecycle.

The `Stop` hook can run deterministic checks on long tasks, so Sana can attach her test run to it. The same event can also nudge Claude to keep going when work remains.

The `PostCompact` hook can re-inject critical instructions after context compression, the step in which a conversation's context is condensed. Sana places her rule about the public interface there so that it returns after each compression. To set up either hook, she can ask Claude to add it.